**Before-and-after tab snapshots in one result**

Sending two tab reports in a single reply, one from before a click and one from after, gets the request rejected with `invalid_request_error`. So does attaching a tab report to the result of a bash call or of your own tool. The report is the `browser_state` block of the Claude API's browser use tool (`browser_toolset_20260801`). It is limited to one per result, on browser member results only, where `text` and `image` are the only other block types allowed.